**`tags` in Update Workspace**

`tags` is an optional body parameter of Update Workspace (`POST /v1/organizations/workspaces/{workspace_id}`) in the Claude API's beta organization API. It carries user-defined tags as a map of string keys to string values, and it also accepts null. One restriction applies to the keys: they may not begin with `anthropic`.

```json
{
  "tags": {
    "team": "search",
    "env": "staging"
  }
}
```